**Q: I've used plenty of search engines, so I assume `(budget OR forecast) AND NOT draft` works in Slack search too?**

It doesn't. The slack-search skill in the partner-built Slack plugin (anthropics/knowledge-work-plugins) warns that the Boolean operators `AND`, `OR` and `NOT` are not supported in Slack search. It also warns that parentheses don't work, so terms should not be grouped with `()`. Two substitutes are available: a space between terms acts as an implicit AND, and `-` excludes a term. Messages that contain both "budget" and "forecast" but not "draft" would be searched for like this:

```
budget forecast -draft
```